**The Local Test page of a Zoom app**

Local Test is the page where a developer tries out a Zoom Team Chat app, according to the team-chat environment setup guide in the Zoom plugin (anthropics/knowledge-work-plugins). Clicking Add App Now and then Allow authorizes the app, and the developer is then redirected to the app's OAuth redirect URL. The same page offers Preview Your App Listing Page, which shows how the app appears in the marketplace.